"What you'd try next" collects the concrete levers left over when `/claude-api hillclimb` finishes tuning a Claude-powered app against an eval. Entries are specific: `effort=medium` looked promising on latency but the prompt wasn't re-tuned for it; the `summarize` tool description is still vague; the judge could move to `claude-sonnet-5-6`. The list also includes ideas that seemed to need a bigger change than the target allowed, and it is given without waiting for the user to ask.